# Before and After: Adding Verification to an Allow-All Inference Hooks Handler

A first AI security server for Inference hooks (Claude Enterprise) often discards the body and allows everything. Before enforcement, this long-running HTTPS service has to check that Anthropic signed each request. In Python the standard library is enough, and the Standard Webhooks project offers libraries for most languages as an alternative.

**Before**, inside `do_POST`:

```python
self.rfile.read(int(self.headers.get("Content-Length", 0)))
```

**After**, the bytes are kept and passed to a check:

```python
body = self.rfile.read(int(self.headers.get("Content-Length", 0)))
```

```python
import base64, hashlib, hmac

def signature_matches(key: bytes, headers: dict[str, str], body: bytes) -> bool:
    lowercased = {name.lower(): value for name, value in headers.items()}
    try:
        message_id = lowercased["webhook-id"]
        timestamp = lowercased["webhook-timestamp"]
        signatures = lowercased["webhook-signature"]
    except KeyError:
        return False
    payload = f"{message_id}.{timestamp}.".encode() + body
    expected = b"v1," + base64.b64encode(
        hmac.new(key, payload, hashlib.sha256).digest()
    )
    return any(
        hmac.compare_digest(expected, candidate.encode())
        for candidate in signatures.split()
    )
```

Here `key` is the secret after `whsec_`, decoded as standard base64 and confirmed non-empty. A separate check must still reject timestamps over 5 minutes off.

What changed:

- **The body stays raw.** HMAC-SHA256 covers ID, dot, timestamp, dot and the untouched bytes, so JSON parsing comes later.
- **Names are lowercased.** Proxies may re-case what Anthropic sent in lowercase. `message_id` equals the body's `request_id` and can serve as the idempotency key.
- **Every candidate is tried.** One matching `v1,<base64>` value suffices. Bytes avoid the error that non-ASCII `str` input raises.
- **Unsigned requests fail.** A secret is required to enable the feature, and the connection test is signed as well. An organization that enabled it before that requirement sends unsigned requests until its administrator generates a secret, so tolerate them only until the administrator confirms it exists.